**There's no Connect tokens section on our tunnel's page in claude.ai, and we run a release older than 3.0.0. How do we fix the wrong tunnel ID we stored?**

A missing **Connect tokens** section marks your MCP tunnel as a research preview tunnel. A **Beta** badge or a **Beta token** on the page means the same thing. For those tunnels, the Claude Enterprise procedure for correcting a wrong domain or ID applies only on release 3.0.0 or later, so it doesn't cover your install as it stands. Two routes are open on an earlier release: follow the process for upgrading from research preview, or contact your Anthropic account team. On release 3.0.0 or later, a research preview tunnel can use the correction steps.